**Client asks my MCP server for a resource that isn't there. What do I send back?**

Return a JSON-RPC error with code `-32602`, which is the Invalid Params code. In the Model Context Protocol (MCP) specification version 2026-07-28 this is a MUST: whenever the requested resource does not exist, the server answers with that error.

```json
{
  "jsonrpc": "2.0",
  "id": 5,
  "error": {
    "code": -32602,
    "message": "Resource not found",
    "data": {
      "uri": "file:///nonexistent.txt"
    }
  }
}
```

Do not reply with a successful result holding an empty `contents` array, since the specification forbids that for missing resources. Earlier protocol versions used `-32002` for this situation, so you may see that code in older implementations.